**We're moving an agent from Claude Sonnet 5.5 to Claude Sonnet 5.6, maybe to an Opus model later. Does the built-in token overhead for enabling tools change much?**

It changes by one token. The overhead is the tool use system prompt, which the Claude API includes automatically when a request uses `tools`. With `tool_choice` set to `auto` or `none` and at least one tool provided, the sizes are:

| Model | Tokens |
| --- | --- |
| Claude Opus 5.6 | 285 |
| Claude Sonnet 5.6 | 285 |
| Claude Opus 5.5 | 286 |
| Claude Sonnet 5.5 | 286 |

Your move from Claude Sonnet 5.5 to Claude Sonnet 5.6 takes it from 286 to 285. These figures exclude your tool definitions and the `tool_use` and `tool_result` blocks, which add their own tokens.